**Q: Our firm has both Wealthbox and Redtail connected. What happens when I run prospect intake in Claude for Financial Advisors?**

The prospect-intake skill follows its "Ask-Once, Then Route Convention" in a fixed order. Claude searches one CRM for the prospect, asks you once which CRM is the book of record, and then searches and writes to only that one. The question comes as soon as the first search returns, whether it produced a match, several candidates, nothing or an unreadable error. Claude must never search the second CRM before you answer. An empty first result is no reason to try the other, since a new prospect often isn't in either. The skill's sample wording is: "I didn't find [prospect] in Wealthbox — is Redtail where you keep prospects, or should this go into Wealthbox as a new contact?"